**Capping how often servers can request completions**

MCP servers can trigger language model calls through a client with no API keys of their own, while the client keeps control over model access, selection and permissions. Restricting the pace of those calls is the client's job. The Model Context Protocol lists it as a SHOULD-level security measure for clients that declare the `sampling` capability, under the name rate limiting. The measure is part of version `2026-07-28`, which also marks the Sampling feature as deprecated.